Several customers of a photo-printing site have their album-layout jobs handled at once by an agent that will soon run commands on a company-owned server. Amara asks who keeps one job from touching another job's files, and who decides which outside hosts the scripts may call.

Her team does. Running commands on your own infrastructure in Claude Managed Agents (beta) means a self-hosted sandbox, and that makes you the operator of the worker hosts, the machines where the agent's bash and file tool calls execute. The operator hardens the sandbox image, controls network egress, and isolates sessions from each other. On the Claude API, storing and rotating the worker's environment key is on the list as well.

If the tools do not need to run on company infrastructure, a cloud environment leaves nothing to operate, and Anthropic gives each session its own fresh Linux container.